# What Claude for Nonprofits Is

Claude for Nonprofits is Anthropic's offering of its AI, Claude, to nonprofit organizations. Anthropic describes it as more than discounted access. In the company's words, it is "the same frontier AI the world's largest organizations run, set up for how nonprofits work and built with nonprofits." The program brings together several parts: nonprofit pricing, skills and plugins for work like fundraising, marketing and hiring, free training, and a network of partners.

## The plugin

One of those parts is the Claude for Nonprofits plugin, a set of skills and integrations. Anthropic built it with about 30 nonprofits that belong to its design partner circle, and every verified nonprofit receives it pre-installed. The plugin holds 14 skills, which fall into four areas: knowing your organization, marketing, your team, and fundraising.

## Connections to existing tools

Claude can be connected to software that a nonprofit already uses. Anthropic names Salesforce, the organization's productivity suite, and nonprofit-specific plugins like Blackbaud, Benevity and Candid. With these connections in place, a team can work across the tools in one place.

## Training

The training component consists of courses and tutorials for nonprofits, which Anthropic provides free of charge. They require no technical background, and their purpose is to help nonprofit teams feel confident using AI. Anthropic says that the pricing, skills, training and partners together give a team "a clear path from first login to real impact on your mission."